A consulting firm's confidentiality obligations to its clients may conflict with a license that lets a software vendor use, process and analyze the firm's data, client project data included, for product improvement. The proposed fix narrows the license with the wording "...limited to aggregated, de-identified data and expressly excluding any Customer Data that identifies Customer's clients or projects." This clause is rated yellow (negotiate if possible) in `flagged-summary-saas.md`, the worked example for the contract-review skill of Anthropic's Small Business plugin.